The `self_hosted` environment type takes the place of cloud environments on a self-hosted Claude Managed Agents server, where an attempt to create a cloud environment returns a `400` error. After creating a `self_hosted` environment, deploy workers for it; workers poll the environment for work. If you already operate self-hosted sandboxes with the hosted service, those same workers can serve your server once you reconfigure them to point at it.